The operations lead for a ferry-timetable assistant wants to know where to click so that conversation records and case files start arriving in the company's bucket. On Claude Platform, this is a workspace setting of Enterprise Frontier Safeguards (EFS, in beta).

After confirming that the bucket can receive Transcripts and Safety Cases, she opens the workspace's Data retention page in the Claude Console at platform.claude.com/data-controls/retention. If **Safety Case and Transcript storage** appears there, she selects her bucket under it and selects that very same bucket under **Sealed Safety Data storage**.

Matching the two matters. A different bucket might not receive Transcripts and Safety Cases, and the save can succeed anyway, so a clean save with mismatched buckets tells her nothing about delivery.